An archived Claude Managed Agents deployment has no status value of its own. It still shows `active`, and the sign of archiving is a time in `archived_at`, which is null for deployments that are not archived. The only other status is `paused`, and `paused_reason` is populated in that state and in no other. The Anthropic Terraform provider exposes `status`, `archived_at` and `paused_reason` as read-only attributes of `anthropic_beta_deployment`, alongside `id`, `created_at` and `updated_at`.